Practitioners who want to discuss enterprise use cases for the Model Context Protocol (MCP), help catalog pain points or coordinate with other groups have a 60-minute meeting for it every month. This meeting is the Working Session of the MCP Enterprise Interest Group, the same group whose Discord channel is named #enterprise-ig.